Rashid's network team has deployed a self-hosted Agent Proxy, and he now has to make the company's Claude Code runners use it. His draft configuration embeds a login in the address and keeps an existing `--proxy-authorization-file` flag.

The setting he needs on the Claude Code self-hosted runner (public beta, Team and Enterprise plans) is `--agent-proxy-url <url>`, or the variable `SELF_HOSTED_RUNNER_AGENT_PROXY_URL`. It is unset by default. His draft breaks two rules. The value must be an `https://` URL that contains no user name or password. The flag also can't be combined with `--proxy-authorization-file` or with `--proxy-authorization-command`, so Rashid removes the old flag along with the login:

```bash
claude self-hosted-runner --environment-secret-file /etc/runner/secret --agent-proxy-url https://proxy.example.com
```